# Decision guide: `--load-connections` or `--load-churn` in the MCP Inspector

The MCP Inspector's load testing offers two ways to put many sessions on a server. Both need HTTP or SSE, and they cannot be combined in one run.

**Choose `--load-connections <n>` for long-lived sessions.** It opens its sessions once and keeps them for the run. Size it with care: `--load-concurrency` and `--load-rate` are totals spread over all the connections, with workers split as evenly as the counts permit. A run with `--load-concurrency 50 --load-connections 10` has 50 workers altogether, and the connection count may not exceed the concurrency.

**Choose `--load-churn` for short-lived sessions.** A server behind a gateway mostly sees many brief sessions, and kept connections never place session setup or per-session state under load. With churn, each worker connects, makes `--load-churn-calls` calls (default `1`), disconnects and begins again. This command runs 20 workers for 30 seconds, each opening a fresh session for every 5 calls:

```bash
mcp-inspector --cli https://example.com/mcp --method tools/call --tool-name search \
  --tool-arg query=mcp --load --load-concurrency 20 --load-duration 30 \
  --load-churn --load-churn-calls 5
```

**Consider authentication in either case.**

| Mode | How extra sessions authenticate |
| - | - |
| `--load-connections` | They reuse the first connection's OAuth token and never start their own sign-in. |
| `--load-churn` | They use stored credentials only, so the CLI's first connection completes any sign-in. |

One hazard applies to `--load-connections` against a server that rotates refresh tokens. If two connections refresh an expired token at the same moment, a refresh can be lost, and the result appears as call errors.